**Troubleshooting: a search for restricted and banned user profiles comes up short**

*Situation:* you are listing Claude API user profiles to find open enforcement actions (restrictions and bans that Anthropic placed). This search is needed alongside organization webhooks, a beta feature, because an action that opened before you registered your endpoint, or before Anthropic turned on event delivery for your organization, gets no `user_profile.enforcement_action_opened` event. It is visible only on the profile. User profile event delivery isn't live in any case, so Anthropic sends none of these events.

The list filter to use is:

```
enforcement_status[]=restricted
enforcement_status[]=banned
```

**The filter returns `400`.** Inspect the `anthropic-beta` header. With `user-profiles-2026-09-04` or an earlier user profiles beta in it, the filter is rejected. Take that value out.

**Profiles come back with no `enforcement_status` or `enforcement_actions`.** The cause is the same header value, which strips both fields from responses, and the fix is the same.

**The scan stops early.** Code that treats a short or empty page as the last one will miss profiles. A response can hold fewer than `limit` profiles, even zero, while more remain. Only `next_page` being `null` marks the end.

**An action you remember is missing.** `enforcement_actions` contains open actions only, each with `type`, `id`, `reason`, `opened_at`, and `expires_at` (a time or `null`). A resolved action drops out of the list.

**A profile with a restriction shows as `banned`.** That is expected when a ban is open too, since an open ban determines the status. `restricted` means that some action other than a ban is open, and `unrestricted` means that none is. Treat an unfamiliar value as `restricted`.